"Need admin approval" is what every user sees on first open of the Claude Outlook add-in if the tenant's admin consent was skipped before deployment. The consent is needed because mailbox and calendar data are read via Microsoft Graph. It is granted once, applies tenant-wide, and does not depend on the cloud chosen to serve the model. The step that handles it is `/claude-for-msft-365-install:consent` in the claude-for-msft-365-install plugin, run ahead of the rollout.